A name used in a Zoom Meeting SDK Electron app may not match the name in another SDK version, since SDK and API names can drift between versions. The remedy is to check current names against Zoom's docs or against the raw-docs folders in the repository, such as `raw-docs/marketplacefront.zoom.us/sdk/meeting-sdk/electron/`, before shipping a release. This caution comes from the Meeting SDK Electron 5-Minute Preflight Runbook, a file in the Zoom plugin of Anthropic's knowledge-work-plugins GitHub repository.